**The 400 response to an admin removal request**

A 400 error is one possible response when the Admin API is asked to remove an admin from a Claude Console organization. Such removals normally work with the right credential, but in a few organizations the request returns 400 no matter which credential is sent. In those organizations, switching among a Console Admin API key, an `org:admin` access token, and a personal or service account key doesn't change the result. A failed removal leaves the admin's access in place.